**Worktrees in Claude Code**

Worktrees give each parallel Claude Code session its own independent file tree. With a separate tree per agent, multiple agents on the same codebase can't clobber each other's changes. Without that separation, two sessions fighting over the same files leads to conflicts. Start a session in a new worktree by giving the worktree a name:

```
claude --worktree feature-auth
```